**Task budget: who shares it and where it fits**

A task budget gives a whole agent loop on Claude Platform one token allowance. Each request in the loop spends from the same total, and the model sees the remainder counting down as it works. This makes it a good match for unattended loops. Size matters: when the budget is too tight, the model may stop early or carry out a reduced version of the task, so set it above what healthy tasks need and check quality on an eval.